Pressed for time, a hotel group's associate counsel wants to know which part of a dismissal review deserves her closest reading.

The termination-review skill in the employment-legal plugin, published in Anthropic's anthropics/claude-for-legal repository, names it: Step 2, the high-risk flag scan, is "the most important step." A flag is a warning sign that the termination could lead to a claim. The skill has Claude check every flag listed in `~/.claude/plugins/config/claude-for-legal/employment-legal/CLAUDE.md`. The default set has eight:

1. Recent complaint
2. Protected leave
3. Protected class + timing
4. Whistleblower
5. Thin documentation
6. Comparator problem
7. Contract/handbook promise
8. Exempt misclassification

If any flag fires, the matter is escalated per that configuration before the termination proceeds.